"Welcome to AI Fluency for Creative Work" is the first lesson of the Claude Academy course "AI Fluency for Creative Work." It includes a 5-minute video and has three learning goals. Learners come to understand who the course is for and what it will and won't do. They recognize the central stance, which is to begin without AI and let analysis determine whether and how to opt in. They also learn to name the concerns that the course helps them navigate.